A craft brewery's inventory platform has a design note reading "when the log format changes, recompute old hashes and delete the old code path." The developer who wrote it pictured a database-style migration. Claude Platform's Access Transparency transparency log (beta) does not migrate. A leaf, the hashed entry for one event, is never changed or re-hashed after it is written, and it holds its version byte permanently. One organization's log can therefore contain `0x01` leaves and `0x02` leaves together, so the verifier keeps its support for the older version.

New leaves follow a simple pattern. Once the log starts writing a version, every new leaf uses that version until the log starts the next one. That includes events with none of the version's optional fields: after a switch to `0x02`, an event lacking `user_profile_id` still gets a `0x02` leaf.